**Q: What does "No file checkpoint found for this message" mean? I passed a real UUID from the stream.**

This Claude Agent SDK error says that no checkpoint data exists for the user message UUID you passed to `rewindFiles()` (TypeScript) or `rewind_files()` (Python). A UUID can be real and still have no file checkpoint behind it. There are three common causes:

- File checkpointing was off in the original session, meaning `enable_file_checkpointing` (Python) or `enableFileCheckpointing` (TypeScript) wasn't set to true.
- You tried to resume and rewind before the session had properly completed.
- The UUID belongs to a user message that carries a tool result. Such a message isn't a checkpoint; checkpoints are the prompts that start a turn.